**Listing documents and injecting one into the chat**

In Claude's web interface, the application can retrieve the list of available documents, show that list on screen, and place the chosen document's content into the chat context. The fetching and the injection are the application's work. This sequence belongs to the "Add from Google Drive" feature, and it illustrates how resources, the app-controlled primitive of a Model Context Protocol (MCP) server, are meant to be used.